**Q: Does running under my own OpenTelemetry span only work for `messages.create`? We mostly send events to sessions.**

Session calls can be wrapped as well. In the Anthropic Python SDK they live under the beta namespace, `client.beta.sessions`, and you place them inside a `tracer.start_as_current_span(...)` block. This sends a `user.message` event to an existing `session` using an `Anthropic` client:

```python
from opentelemetry import trace

tracer = trace.get_tracer("my-service")

with tracer.start_as_current_span("summarize_issues"):
    client.beta.sessions.events.send(
        session.id,
        events=[{"type": "user.message", "content": [{"type": "text", "text": "Summarize the open issues"}]}],
    )
```

Because the SDK is called from inside your span, `summarize_issues` contains the SDK span, which in turn contains the Claude API span.